Getting a network-drive folder into a session always takes an action from the person at the keyboard in Claude Desktop on third-party (3P) on Windows. That person either selects the folder through the folder picker or answers with **Allow** if the app asks whether the agent may access it. The agent has no way to add such a path by itself, and this restriction of attachment to the user is a security boundary.